Customer-managed encryption keys (CMEK) for Claude Enterprise are generally available in two places: on claude.ai and in Claude Code in the terminal. CMEK is the feature through which an eligible Claude Enterprise organization encrypts certain new Claude data at rest with a key in its own cloud account. General availability does not remove the access step, since an organization still asks its Anthropic account team for access.